Size limits were the first thing a magazine publisher's developer fixed: the reverse proxy now accepts 500 MB bodies and 50-minute requests. Even so, uploads of full print-issue documents to the proofreading agent sometimes drop. The proxy still collects each request before forwarding it and closes connections that stay quiet for a minute.

The publisher runs a self-hosted Claude Managed Agents server, and these uploads go to the Files API, which is in preview there and requires the `self-hosted-files-2026-12-09` beta. For `POST /v1/files`, a proxy needs two settings beyond size and duration. Buffering must be turned off, and the idle timeout must be longer than 10 minutes. A timeout of exactly 10 minutes doesn't meet that requirement.

With buffering disabled and the one-minute idle timeout raised past 10 minutes, the proxy has all four settings required for large, slow uploads.